**Questions and answers: the evidence in the Claude Science product guide's foreword**

*Which studies does Anthropic's Claude Science product guide cite?*
Its foreword draws on two. One is Deloitte's 2026 Life Sciences Outlook, a survey of 280 biopharma and medtech leaders. The other is Anthropic's own internal research, which came from interviews with researchers across chemistry, physics, biology, and computational fields.

*What did the industry leaders tell Deloitte?*
As the guide reports it, 78% expected AI to have a central role in driving major change that year. Full implementation of AI tools into daily workflows was reported by only 14%, while another 40% were still working toward it.

*What did the scientists tell Anthropic?*
Most wanted more AI in their research: the figure was 91%. The barrier to adoption that 79% placed first was trust and reliability.

*What does the guide say separates leading labs from the rest?*
Anthropic's argument is that the labs and R&D organizations pulling ahead "aren't the ones with the most compute or the biggest bioinformatics teams." They are the ones that have collapsed the distance between the question a scientist asks and a result that can be defended.

*What is the "toil tax"?*
It is the guide's phrase for what everyone else is still paying on every experiment. The guide adds that the resulting gap "only compounds."

*Does the foreword name organizations that use Claude?*
It names Novo Nordisk, the Garvan Institute, and Benchling. The guide gives them as examples of life sciences organizations that use the broader Claude product family, which Claude Science sits inside, for the document, regulatory, and enterprise work surrounding the science.